**`compaction_control`: when the ticket demo's context reset**

`compaction_control` makes the Anthropic Python SDK (0.74.1 or later) monitor token usage and compact the conversation, meaning summarize and clear it, when a threshold is exceeded. In the support-ticket workflow of the November 24, 2025 Claude Cookbook tutorial, the context reset automatically once processing several tickets had generated 5k+ tokens of tool results. The threshold is configurable, so the 5k figure describes that workflow. This is the SDK-based form of compaction, and the tutorial recommended server-side compaction for anyone using Opus 4.6.